Duplicate names clutter the membership roster of an amateur astronomy society, so its developer uploads `roster.csv` and instructs an agent to clean it and save over the original.

Saving over it is not possible. Files uploaded through the Files API and mounted into a Claude Managed Agents (beta) session are read-only. The agent can read `/mnt/session/uploads/roster.csv`, but a modified version has to be written to a new path.

Since the society wants the cleaned roster back, a convenient destination in a cloud environment is `/mnt/session/outputs/`, whose contents the Files API captures for later listing and download. The revised instruction says: "Read /mnt/session/uploads/roster.csv, merge the duplicates, and write the result to /mnt/session/outputs/roster-clean.csv." The agent needs the `write` or `bash` tool enabled to create that file. A self-hosted sandbox lacks the outputs directory.